Before a weekend sale, a retired teacher wants a side-by-side view of three televisions. She has installed Claude in Chrome, the browser extension for paid plan subscribers, but is unsure what to prepare and wonders whether she must click through every page herself.

Two things need to be ready. First, Claude has to know the products: she can either tell Claude which televisions she wants to compare or open each product page in its own browser tab. Second, she must be logged into Google Docs, because Claude drafts the comparison there.

Clicking between pages is not her job. Claude in Chrome navigates between the tabs on its own, so everything only has to be accessible in her browser. Once the pages are open and she is signed in, she asks for the comparison in a Google Doc.